**Replacing the CLI poller with application code**

A team that would rather launch sandboxes from a Python, TypeScript, or Go program than from a script called by `ant beta:worker poll --on-work` can move the claiming into that program. The work splits in two: the SDK polls the queue of the self-hosted Claude Managed Agents (beta) environment and yields claimed sessions, and the program starts a sandbox for each. The entry points are `work.poller()` for Python, `new WorkPoller()` for TypeScript, and `environments.NewWorkPoller()` for Go.